**Q: I updated my Claude Managed Agents session on Amazon Bedrock while the agent was mid-turn. I assumed the change kicks in immediately, but does it?**

It does not take effect in the turn that is already underway. The new configuration applies from the next turn.

You can confirm that the update registered by watching the session's event stream (`GET /anthropic/v1/sessions/{session_id}/events/stream`, part of the Managed Agents beta on Bedrock). The service emits a session updated event, typed `BetaManagedAgentsBedrockSessionUpdatedEvent`, when a session update changed at least one field. Note that condition: the event is tied to an update that actually altered something. Treat it as notice that the configuration changed, and expect the agent to work under the new settings starting with the following turn.